The new general counsel of a hardware distributor has fifteen minutes between meetings and no wish to type out a company history for a contracts assistant.

She doesn't have to. Part 1 of the cold-start interview in Anthropic's Commercial Counsel plugin (`commercial-legal`, in anthropics/claude-for-legal), titled "The team" and budgeted at 2-3 minutes, asks what the company does. The skill calls this "the single most important context", because a SaaS vendor's playbook, a hardware distributor's playbook and a services firm's playbook are completely different. A playbook is the team's set of contract positions.

She can paste a link to the company website, its "about" page, its Wikipedia article or its latest 10-K, and Claude extracts what it needs. Or she can give one sentence: what the company sells, to whom, and how (direct sales, channel, marketplace or subscription).